**Tools named for components, elements, styles and pages**

Components, elements, styles, variables, fonts, pages and assets all appear in tool names on one Claude marketplace listing. The names are `data_component_builder`, `data_component_tool`, `data_element_builder`, `data_element_tool`, `data_style_tool`, `data_variable_tool`, `data_fonts_tool`, `data_pages_tool` and `data_assets_tool`, joined by `data_whtml_builder`. All ten are part of the Webflow plugin for Claude, which connects Claude directly to Webflow, a visual platform for building and running professional websites.